**Q: We built a router that picks an effort level for each user message. It started returning 400s after we moved Claude Sonnet 5.5 to `thinking: {"type": "between_tools"}`. Coincidence?**

No, the two are connected. Under `between_tools`, the setting that removes up-front thinking, Claude Sonnet 5.5 keeps one effort level for the whole conversation. When your router sends a per-message `output_config.effort` that differs from the level already in effect, the Claude API answers with a 400 error.

You have two ways out. Keep `between_tools` and leave effort alone once the conversation has started, or move these conversations to adaptive thinking, which supports varying effort from turn to turn. A router like yours needs the second option. Per-message effort is in beta.